**We launched a campaign, traffic jumped, and the Claude API started throwing 429s. We're definitely below our rate limits, so surely this is a bug?**

It can be expected behavior. A sharp rise in usage can produce a 429 even while you remain under your rate limits. These are called ramp limits, and a sudden launch spike fits that description.

A 429 `rate_limit_error` has other causes to rule out too. Your organization may have:

- hit a rate limit,
- reached the monthly spend cap for its usage tier, or
- reached a spend limit on the Claude Code workspace.

Heavier traffic also raises usage toward the monthly cap, so check the error code to distinguish the tier spend cap from a rate limit.